# Three dimensions of availability: API, platform and model for Claude message threads

Whether a Claude Platform feature is usable in a project depends on which API exposes it, which platform hosts it, and which model runs the request. Message threads give a compact illustration. A message thread is a conversation that the server keeps for a short time, so a client sends only the new messages and the previous response `id` on later turns.

**API.** One API is listed for threads: the Messages API. A Message Batches item that includes `thread` ends with an `invalid_request_error`, and a token counting request that includes it returns a 400 error.

**Platform.** That single API entry covers four platforms: the Claude API, Claude Platform on AWS, Claude Models on Google Cloud (Anthropic managed) and Microsoft Foundry. All four share the same status, beta, and the same model support. A developer on Foundry or on the Anthropic-managed Google Cloud offering therefore has the access that a Claude API developer has. One detail differs: the only form of compaction at a token threshold that threads accept (the `compact_20260112` edit with `pause_after_compaction` set to `true` and no `instructions`) is available on the Claude API, Claude Platform on AWS and Microsoft Foundry.

**Model.** Status does not vary by model. Threads are in beta on `claude-opus-5-5`, on `claude-sonnet-4-6`, on `claude-haiku-4-5-20251001` and on every other model that supports them.

Beta features are reached through beta headers. Such a header lets a request use experimental features and new model capabilities before they become part of the standard API. The value for message threads is `message-threads-2026-08-12`.